Every September a university lab takes in new researchers, and Hyun-woo, who handles its systems, keeps a handwritten roster of who belongs to which team in the lab's Claude organization. He would rather have code read the current roster and put newcomers on it.

The Anthropic Python SDK has beta methods for the members of an RBAC (role-based access control) group. `client.beta.organization.rbac_groups.members.list(rbac_group_id, **params)` issues a GET and returns `SyncPageCursor[BetaRBACGroupMember]`. `members.add(rbac_group_id, **params)` issues a POST and returns one `BetaRBACGroupMember`. The two calls share the path /v1/organizations/rbac_groups/{rbac_group_id}/members, and both take the group's ID as their first argument. Here `client` is the SDK client, and the dictionaries carry each method's keyword parameters.

```python
roster = client.beta.organization.rbac_groups.members.list(rbac_group_id, **list_params)
member = client.beta.organization.rbac_groups.members.add(rbac_group_id, **add_params)
```